**A note to a new teammate on our Go agent's tools**

Welcome aboard. Our service calls the Claude API with the Anthropic Go SDK, and its request declares four tools that Anthropic defines:

```go
Tools: []anthropic.ToolUnionParam{
    {OfWebSearchTool20260318: &anthropic.WebSearchTool20260318Param{}},
    {OfCodeExecutionTool20260120: &anthropic.CodeExecutionTool20260120Param{}},
    {OfBashTool20250124: &anthropic.ToolBash20250124Param{}},
    {OfTextEditor20250728: &anthropic.ToolTextEditor20250728Param{}},
},
```

The lines look alike, but they split into two groups. The first pair, web search and code execution, is server-executed, so we write no code to run them. The second pair, bash and text editor, is client-executed. When a `tool_use` block (Claude's request to call a tool) names one of those, our process does the work locally and reports back.

You will notice digits in every struct name. The SDK names these structs with a version suffix followed by `Param`. Tools that we don't use yet follow the same pattern: the memory tool is `MemoryTool20250818Param`, and web fetch is `WebFetchTool20260318Param`.

Reporting back takes three helpers, in this order:

```go
messages = append(messages, resp.ToParam())
// ...run the tool locally, producing result...
toolResults = append(toolResults,
    anthropic.NewToolResultBlock(block.ID, result, false))
messages = append(messages, anthropic.NewUserMessage(toolResults...))
```

`resp.ToParam()` converts the `Message` that we received into a `MessageParam` that fits in the history, and we append it before processing any tool call. `anthropic.NewToolResultBlock` takes the tool use ID, the content and an error flag, and produces one `tool_result` block. `anthropic.NewUserMessage` is variadic, so all results from one response travel together as a single user turn.